Commit `a97b9a2` of `anthropics/claude-cookbooks` is where to look for the pre-move code of Anthropic's Slack example for Claude Managed Agents. The directory at that commit is reachable at this address:

```
https://github.com/anthropics/claude-cookbooks/tree/a97b9a2dc300635f0c26b5e05d0b54bbe0279ee5/managed_agents/slack
```

It holds the final cookbooks version of the Slack × Claude Managed Agents app, as it stood in `managed_agents/slack` before the example moved to the claude-quickstarts repository.